**Q: I'm the Organization Owner on our Team plan, and our genomics group wants the single-cell-rna-qc skill in Claude.ai. Is there anything I need to enable before uploading it?**

Yes, there are two switches to check. As an Organization Owner on a Team or Enterprise plan, open Organization settings in Claude.ai, search for "Skills", and click the first result. Make sure the switch for skills and the switch for code execution are both turned on; confirm each one, not only the skills switch. With both on, you can go ahead and upload the zip file for single-cell-rna-qc, the skill that lets Claude run quality control on single-cell RNA-seq data, to your organization's skills and plugins.